**Worked example: a disputed threshold during employment-legal setup**

This example follows the instructions in the `cold-start-interview` skill, the setup interview for the `employment-legal` plugin in the `anthropics/claude-for-legal` GitHub repository. X and Y stand for two different values.

**Preparing the turn.** Suppose Claude has one question to ask with 5 subparts. The skill counts that as 5 questions, above its limit of 2-3 answerable prompts per turn. The question therefore has to be split across turns so the user can answer without scrolling, in structured tap-through form where possible.

**The answer.** The user replies that a certain legal threshold is X. A threshold is one of the user-stated legal facts the skill singles out for verification, together with rule citations, statute numbers, case names, deadlines, jurisdictions and registration numbers. Where such a fact can be sanity-checked, the check comes before the fact goes into the configuration.

**The conflict.** Claude's understanding is that the threshold is Y. The same handling would apply if X conflicted with something the user had pasted. The skill has Claude surface the mismatch in these words:

> "You said the threshold is X; my understanding is Y — can you confirm which goes in the profile? `[premise flagged — verify]`"

The user confirms which value is recorded.

**The reason.** According to the interview's orientation, the plugin writes what it learns about the user's practice, risk calibration and house conventions into a plain-text file and reads from it every time. Any answer can be changed later, but a wrong fact written into the plugin's CLAUDE.md propagates into every future output. The skill calls catching such an error during setup "one of the highest-leverage moments in the product."